Suppose you want the deeper cloud review of your branch and also want Claude to make the resulting edits without a separate request from you. Claude Code can run the review in the cloud, wait until the findings return to your session, and then ask Claude to apply them to the working tree. The `ultra` argument selects the cloud review, named ultrareview, which requires a claude.ai account login among other things. The `--fix` flag adds the step that applies the findings. Together they form `/code-review ultra --fix`.